A backend developer asks Claude in Slack to submit a test payload to a partner's public API. The admin has allowlisted the exact hostname for that channel, but Claude reports that the request was blocked.

In Claude Tag, a host with a domain entry (an allowlisted hostname in a bundle) can stay blocked for three reasons worth checking here:

- **Port:** if the service listens on something other than 443, that port must be listed in the entry.
- **A block:** an entry with a **Blocked** badge, in any bundle that applies to the channel, may cover the request.
- **Method:** a **Read-only** entry doesn't allow `POST`, `PUT`, `PATCH`, or `DELETE`.

Method is the likely cause if the payload goes out as a `POST`, since new entries are **Read-only** unless changed. The admin chooses **Edit** from the entry's menu and selects **All methods** or **Custom** under **Advanced**.